The artifact of a Claude-made home screen widget in Claude for Android can be deleted somewhere other than through "Delete widget" on the widget's page. If you delete it that way, also delete the widget's scheduled task under Scheduled. A scheduled task keeps running until it's deleted, and each run counts toward your usage limits. Claude-made widgets are in beta on the Pro, Max, and Ultra plans.